**What an agent knows about a skill at the start of a session**

At the beginning of a chat session, an agent that supports Agent Skills has not read any skill's full instructions. It has looked through the default skill directories and taken two things from each `SKILL.md` file: the `name`, a short identifier, and the `description`, which says when to use the skill. For a skill like `roll-dice`, that is sufficient to recognize a later dice request as a possible match. This opening scan is called the discovery stage.